**Q: A colleague told me the FDA clinical protocol template in Anthropic's clinical-trial-protocol skill requires imputation for missing data on secondary endpoints. Is that so?**

A: No. Section 9.4.3 of the template, found in the anthropics/healthcare repository, asks you to describe how missing data will be handled, and its example is the "type of imputation technique, if any," along with a justification. The words "if any" leave room for a plan that uses no imputation. The same item goes beyond missing values: the protocol should also describe its approach to outliers, to nonadherence and to participants lost to follow-up for each secondary endpoint.